**`advisor_tool_result_error` codes**

`advisor_tool_result_error` is the error shape for the `content` of an `advisor_tool_result` block, which reports on the advisor tool in the beta Claude Messages API (`POST /v1/messages`). Its `error_code` is one of seven strings:

- `max_uses_exceeded`
- `prompt_too_long`
- `too_many_requests`
- `overloaded`
- `unavailable`
- `execution_time_exceeded`
- `model_not_found`

```json
{"type": "advisor_tool_result_error", "error_code": "overloaded"}
```